A finance analyst at an appliance maker keeps a spreadsheet for the product-manual chatbot, with one cell reading "reused input = 10% of normal." After the team moved from Claude Opus 5 to Claude Opus 5.6, the forecast came out too high.

That cell has to become a per-model column, because prompt cache reads, tokens served from a previously cached prefix, have no universal price. The multipliers on the base input token price are:

- 0.1x as the standard rate, which covers Claude Opus 5 ($0.50 per million tokens on a $5 base).
- 0.05x for Claude Opus 5.6, Opus 5.5, Sonnet 5.6 and Sonnet 5.5. Opus 5.6 reads cost $0.20 on a $4 base.
- 0.025x for Claude Fable 5.2, Mythos 5.2, Fable 5.1 and Mythos 5.1, the two Mythos models having limited availability. Fable 5.2 reads cost $0.20 on an $8 base.